Calling `AsIChatClient` with a model ID on an `AnthropicClient` is the first link in the chain that produces an `IChatClient` in the Anthropic C# SDK. `IChatClient` is the interface from `Microsoft.Extensions.AI.Abstractions`. Following it with `AsBuilder`, `UseFunctionInvocation` and `Build` adds function invocation. Prompts then go through `GetResponseAsync`, along with a `ChatOptions` object, named `options` here:

```csharp
using Anthropic;
using Microsoft.Extensions.AI;

AnthropicClient client = new();

IChatClient chatClient = client.AsIChatClient("claude-opus-5-6")
    .AsBuilder()
    .UseFunctionInvocation()
    .Build();

Console.WriteLine(await chatClient.GetResponseAsync("Tell me about IChatClient", options));
```